Whether the stored Sentry credential still works can be tested at any time in the Sentry autofix quickstart for Claude Managed Agents. The test returns `valid`, `invalid` or `unknown` and names the refresh or MCP step that failed. It also happens automatically: right after saving the credential, `sentry-login` probes it and prints `credential: validation status <status>`. For a manual check, take the vault ID from `claude-lock.json` under `./agents/issue-fixer/vault.yaml`, list the vault's credentials to get the credential ID, and run the `ant` CLI's `mcp-oauth-validate` command:

```bash
ant beta:vaults:credentials list --vault-id <vault-id>
ant beta:vaults:credentials mcp-oauth-validate --vault-id <vault-id> --credential-id <credential-id>
```